**View** on the Verification Portal's **Enterprise Frontier Safeguards** card means your company has already applied for the beta, which only eligible organizations can get. On the application's page, **Finish setup** takes you to the terms; if that button isn't shown, you wait for Anthropic's decision. A card that shows **Apply** means you still need to apply. On Claude Platform on AWS, when you can't open the portal or none of these cases explains your lack of access, ask your Anthropic account team or contact support.